When an agent's versions span several pages, the Claude API's beta Managed Agents endpoint List Agent Versions returns an opaque cursor with each response that has results still to come. A client sends that cursor on its next request and stops once the response gives null in place of a cursor, which means nothing remains. The response field that carries the cursor is `next_page`, and the optional string query parameter that accepts it is `page`.